**The `"deleted"` status**

`"deleted"` is a value of a server's `status` field in the MCP Registry, which is in preview. It typically indicates that the server has violated the registry's moderation policy. That policy is permissive, and a violation suggests that the server might be spam, malware, or illegal. Aggregators, the downstream consumers that maintain their own index of registry data, may prefer to remove servers with this status from that index.